**Glossary: similar names in Claude usage reporting**

**Claude Console organization.** An organization on Claude Platform. It authenticates to usage and cost reports with an Admin API credential.

**Claude Enterprise organization.** An organization on claude.ai's Enterprise product. It authenticates to usage and cost reports with an Analytics API key.

**Usage and Cost API (legacy).** The pair of endpoints `/v1/organizations/usage_report/messages` and `/v1/organizations/cost_report`, which produce usage and cost reports. It remains supported for Claude Console organizations. A Claude Enterprise organization has no access to it.

**Claude Enterprise Analytics API, cost and usage endpoints (legacy).** These have the opposite availability. Claude Enterprise organizations call them with an Analytics API key, and Claude Console organizations can't call them.

**Usage and Cost Analytics API (beta).** The API to use for new integrations. It offers more dimensions for grouping and filtering usage and cost than the legacy Usage and Cost API, and an integration already built on that legacy API can be migrated to it. Of the three APIs, it's the one that serves both products.

**Admin API key.** A Claude Console key that begins with `sk-ant-admin01-`. A Console organization can present it, or another Admin API credential, to either the beta Usage and Cost Analytics API or the legacy Usage and Cost API.

**Analytics API key.** The key type that Claude Enterprise organizations present, both to the beta Usage and Cost Analytics API and to the legacy Claude Enterprise Analytics API cost and usage endpoints.

The word "Analytics" appears in two of the API names, and the status label separates them: the Usage and Cost Analytics API is in beta and open to both products, while the Claude Enterprise Analytics API's cost and usage endpoints are legacy and Enterprise-only.